The join-keys reference (`join-keys.md`) of the Claude for Manufacturing `data-consolidate` skill illustrates how identifiers drift between plant systems with one example part written four ways. The ERP (enterprise resource planning) item master has `PN-4471-B`, the MES (manufacturing execution system) production export has `4471B`, the quality inspection export has `4471-B Rev 2`, and the maintenance spares list has `Bracket, Upper, 4471`. All four name the same part. Only the first three are joinable, and none of them match as-is.